**Alice's tokens and Bob's tokens are stored separately. Do I need a separate agent for each of them?**

No. In Claude Managed Agents (beta, header `managed-agents-2026-04-01`), one agent can serve both, because the choice of credentials is made per session. A vault is the collection of credentials belonging to one end user, and you attach it by passing its ID in the `vault_ids` list when the session is created. In the Python SDK:

```python
session = client.beta.sessions.create(
    agent=agent.id,
    environment_id=environment.id,
    vault_ids=[vault.id],
    title="Alice's Slack digest",
)
```

For Bob, make the same call with the ID of his vault. The spelling varies by SDK language: Java uses `vaultIds`, PHP uses `vaultIDs`, C# uses `VaultIds`, and Go uses `VaultIDs`.